**Thought experiment: left terminal, right terminal**

Picture two terminals on one machine, both using `ant`, the Claude Platform CLI. The left one is kept for administration, and the right one is for everyday scripts. In the left terminal you run:

```bash
ant profile list
unset ANTHROPIC_API_KEY
ant auth login --profile admin --admin
export ANTHROPIC_AUTH_TOKEN=$(ant auth print-credentials \
  --profile admin --access-token)
```

The list showed an asterisk next to `default`, marking it as the active profile at the start.

**What changed on the right?** Its environment variables are untouched, because `unset` and `export` reach only the shell where they ran. The active profile did change. It is now `admin` for both terminals, and a client on the right that uses the active profile can run as an admin until you switch back.

**How is the left restored?** Closing it undoes the variable changes. To keep it open, unset `ANTHROPIC_AUTH_TOKEN` and set `ANTHROPIC_API_KEY` again if you use one.

**How is the right restored?** Run `ant profile activate default`. The admin credential survives that switch on disk. When you won't need it next session, `ant auth logout --profile admin` revokes its tokens on the server and deletes it. A plain `ant auth logout` would now miss it, since that form removes the stored credentials of the active profile, which is `default` again.

**And if `admin` were the only profile?** There would be nothing to switch back to. `ant auth logout --all` handles that case: it revokes the tokens on the server and removes every profile and credential, organization and workspace settings included.